**One of our dashboards has no convenient export button, and its charts only label a few points. Am I stuck typing values in by hand?**

Probably not. Claude in Chrome, which connects Claude to websites in your browser, reads visual data. Point Claude at a chart in the browser and it extracts the underlying numbers, going beyond the values that happen to be labeled. This works on dashboards, reports and data tools that don't offer easy exports.

In a Claude Cowork task, those extracted numbers can be combined with data from your local files in the same conversation. You could, for example, have Claude pull economic figures from a site in the browser and set them against revenue from your board decks in one comparison chart.